Run pooling is how Anthropic produced its scores on Chartography, Surge AI's chart-reading benchmark, on Claude Managed Agents. Each configuration combines two runs, or three for Claude Opus 5.5, and runs of one configuration spread by up to 10 points. Claude Sonnet 4.6 graded in place of the reference judge, and the benchmark ran with tools. The scores therefore compare only with each other. They do not compare with the published leaderboard, nor with the Claude Opus 5.5 system card, which uses a different grader and `max` effort.